One piece of Java code can extract the ID from any Claude Managed Agents session event, with no check of whether the event is an agent message, a tool call or a status change. The `id` field crosses all event variants, and the Anthropic Java SDK pattern reads it from the event's underlying JSON. Two unwraps are involved, one for the raw value and one for its object form, followed by a string conversion. The entry point is the `_json()` method, and the map values are `JsonValue` objects from `com.anthropic.core`.

```java
import com.anthropic.core.JsonValue;
import java.util.Map;
import java.util.Optional;

for (var past : client.beta().sessions().events().list(session.id()).autoPager()) {
    Optional<Map<String, JsonValue>> obj = past._json().orElseThrow().asObject();
    System.out.println(obj.orElseThrow().get("id").asStringOrThrow());
}
```